**Q: I'm new to managing our account. Our Claude Enterprise plan is the sales-assisted kind, so where do I start if we want to end it?**

Start with a person at Anthropic. For a sales-assisted Claude Enterprise plan, you discuss cancellation by reaching out to your organization's Anthropic Contact or to Anthropic's Sales team at claude.com/contact-sales.

You may have seen instructions about cancelling from Organization settings > Billing. Those describe self-serve Enterprise plans, where an Owner or Primary Owner cancels directly in settings. Since yours is sales-assisted, the conversation with your contact or Sales is the route that applies.